**Availability and approval in `agent_toolset_20260401`**

In the Anthropic Terraform provider, which is public beta software, the `anthropic_beta_agent` resource describes a Claude Managed Agents agent. Its `tools` list can include an `agent_toolset_20260401` block, and that block is configured on two levels.

The broad level is `default_config`, which holds the default configuration for all tools in the set. The narrow level is `configs`, a list whose entries override the configuration of a single tool. Neither attribute is required.

Within `configs`, the `bash` and `edit` blocks have identical shapes, and each answers two separate questions. The first is whether the tool exists for the agent at all. An optional Boolean named `enabled` says whether the tool is enabled and available to Claude, and where it is set, it wins over the `default_config` setting. The second question is how calls to the tool are approved. That is the job of the optional `permission_policy`, which governs whether a tool call goes through with automatic approval or needs confirmation. The policy offers three nested options, `always_allow`, `always_ask` and `auto`, and none of them has attributes of its own.

Since each tool has its own block, the two tools can carry different policies in the same toolset:

```terraform
tools = [{
  agent_toolset_20260401 = {
    configs = [
      { bash = { enabled = true, permission_policy = { always_ask = {} } } },
      { edit = { enabled = true, permission_policy = { always_allow = {} } } },
    ]
  }
}]
```

In this configuration both tools are available regardless of the toolset default, `bash` uses the `always_ask` policy, and `edit` uses `always_allow`.